A FISMA Authority to Operate is not enough by itself when a government agency with Specialized Access in Anthropic's Cyber Verification Program wants it to satisfy the Managed Devices and Malware Protection, Background Checks, and Incident Procedure requirements. The authorization has to be accompanied by an independent Inspector General assessment, carried out every year, against NIST SP 800-53. This condition is part of the Government Entities provision, which also accepts an equivalent national scheme and leaves the rest of the requirements in effect.